**Q: I'm new to co-browsing and trying to picture the whole thing before I write any code. What stages does a Zoom Cobrowse SDK session go through from beginning to end?**

There are five stages, according to the zoom-cobrowse-sdk skill in the partner-built Zoom plugin for Claude. The skill writes the complete flow as init → start → PIN → connect → end. Initialization comes first, then the session is started. The PIN step follows, then the connection, and finally the session ends. The skill covers this flow in its Session Lifecycle guide, `concepts/session-lifecycle.md`, which explains the customer and agent flows along with PIN generation, connection and reconnection. That guide is also a step in the skill's learning path for newcomers.